**Your admin added a connection, but Claude in Slack doesn't mention it**

A newly added service can be fully working while Claude, in an older Slack thread, says it lacks it. Naming the service in your request is enough to get Claude to use it, even though Claude never announced it. A fresh thread needs no such hint and finds the connection automatically. The gap exists because a running Claude Tag session receives no notice of connections added after it began.